The **Claude's connectors** tab is where an admin adds Atlassian Cloud to Claude Tag. Open **Organization settings > Claude Tag > Claude's connectors** and click **Add**. Select **Jira & Confluence**, keep **Paste an API key** as the selected option, and click **Continue to Jira & Confluence**. The connect form comes next and asks for the dedicated Atlassian account's email address, its API token, and the site's hostname.